**Uploading reference files once**

Every time Kenji, a freelance web developer, opens a new chat about a client's site, he attaches the same requirements document and pastes the same snippet of configuration code. By the tenth chat the routine is wearing on him.

The project knowledge base in a Claude project replaces this habit. It is the area on the right side of the project's main page, and whatever is uploaded there is used across all chats within that project.

Kenji opens his project for the client, clicks the "+" button and uploads his material. Documents, text files and code snippets are all suitable. Claude processes the content and uses it as context in the project's chats, so his next conversation there starts with the requirements and the snippet already available. Projects are open to all users, with free accounts capped at five.